**Q: Can I disable the major-version check in the Anthropic C# SDK? A vendor library of ours is stuck on an older major version.**

Yes. The check arrived in version 13.11.0 (2026-11-19): building a client throws `AnthropicException` when the app has a library compiled against a different major version of `Anthropic`. An `AppContext` switch turns it off, and the call has to come before you build a client:

```csharp
AppContext.SetSwitch("Anthropic.CheckAssemblyVersionCompatibility", false);
```

Switching the check off removes the exception but leaves the mismatch in place. Your vendor's library was still compiled against another major version, so it can misbehave without any error. Upgrading or rebuilding that library is what actually resolves the problem.